# Design note: who starts `/code-review`, and where it runs

**Context.** `/code-review` is a skill bundled with Claude Code. In a terminal session it normally runs as a background subagent, a helper with its own context window, and the findings arrive when the review completes. A developer has two choices to make about it.

**Who can start it.** Typing the command is one of three routes. Claude can run the skill after a plain-language request such as "review my changes", and a session-scoped scheduled task can run it when its prompt is `/code-review`. Such a task never launches the cloud review, so its prompt should leave out the `ultra` argument.

A developer who wants reviews only on a typed command can add this entry to a settings file such as `~/.claude/settings.json`:

```json
{
  "skillOverrides": {
    "code-review": "user-invocable-only"
  }
}
```

The entry blocks Claude and scheduled tasks alike, so it doesn't suit someone who relies on a scheduled review. Typing `/code-review` keeps working.

**Background or foreground.** The review moves to the foreground in three cases:

- It runs non-interactively, through the `-p` flag or the Agent SDK. Claude Code then waits for a local review and puts the findings in the response.
- `CLAUDE_CODE_DISABLE_BACKGROUND_TASKS` is set to `1`. The cost is that other background task features are turned off too.
- `/code-review` is run again while an earlier review is still in progress.

**Consequence for `--fix`.** A foreground review edits the working tree during your own turn, so `/rewind` restores its edits as usual. After a background review, `/rewind` restores only the files Claude had already edited in the conversation, and git is needed to revert the rest.